Asked to write one weekly summary for an entire company, a chief of staff starts pasting in every small bug fix from every group, and the draft balloons. She needs a rule for how detailed each item should be.

Anthropic's anthropics/skills repository has one, in the internal-comms skill's guide to 3P updates ("Progress, Plans, Problems"). A 3P update can cover a team of any size, all the way up to the whole company, and the bigger the team, the less granular the items should be. The guide illustrates this with two cases. A mobile team might list "shipped feature" or "fixed bugs." A whole company might list meatier items such as "hired 20 new people" or "closed 10 new deals." Since her update covers the company, she drops the individual fixes and keeps items at the scale of hiring and deals.